A Python loop over Safety Cases can print more than 100 lines even though the request set `limit=100`. That's expected in Anthropic's Safety Cases API (beta, part of the Compliance API): iterating over the result fetches more pages as needed, so `limit` is the page size and not the total. The job below runs against the Claude API with a Console Admin API key and reads, in ascending `updated_at` order, the cases updated since a stored time.

```python
import os
import anthropic

client = anthropic.Anthropic(api_key=os.environ["ANTHROPIC_ADMIN_KEY"])

for case in client.beta.compliance.review.cases.list(
    updated_at_gte="2026-11-23T18:15:34Z",
    order_by="updated_at",
    order="asc",
    limit=100,
):
    print(case.id, case.status.type, case.updated_at)
```

The method doing this work is `client.beta.compliance.review.cases.list`.